**Q: My stream from Claude Sonnet 5.6 on Amazon Bedrock ended in an `error` event, and the non-streaming version sometimes gives a 400. The same body usually works. Is my request malformed?**

Not if the cause is schema enforcement. When structured output from Claude Opus 5.6 or Claude Sonnet 5.6 never matches your JSON schema, the usual signal is a 200 with `stop_reason: "schema_enforcement_failed"`. Amazon Bedrock reports that failure as a 400 instead, or as an `error` event on a stream. On a message thread, a stream that has already sent part of the tool call also ends with that event.

The request is valid in these cases. Treat the error like the stop reason: discard the output, run none of its tool calls, and consider resending.